Before a workbook that Claude edited is treated as finished, its changes should always be reviewed. The outputs are then measured against two things: the standards of the organization and the judgment of the person doing the work. Reviewing changes and verifying outputs in this way are among the guidelines for safe and effective use of Claude for Excel, Anthropic's Excel add-in.